`diff:back` is the Claude Code keybinding action for going back in the earlier diff viewer, the one `/diff` opens outside fullscreen rendering when the `cc-plugin-diff` mod is disabled. It sits in the `DiffDialog` context and is unbound by default. Escape performs the back action through `diff:dismiss`. The previous default for `diff:back`, Left in the detail view, was removed in v2.1.203.